**Should I change the date in `code_execution_20260120` to today's date?**

A coworker's Messages API request has this Python line, and the date looks old to me. I figured it's a timestamp that I'm supposed to update.

```python
TOOLS = [{"type": "code_execution_20260120", "name": "code_execution"}]
```

**Answer:** Don't swap in today's date, because it isn't a timestamp. The date at the end of the `type` value identifies the version of the code execution tool, the tool that lets Claude run Python in a container on Anthropic's side. Your coworker's request uses the version `code_execution_20260120`. The current versions are listed in Anthropic's Tool reference, so when you want to confirm or change the version, copy the `type` value from that list.